Anthropic's article "Common workflow patterns for AI agents—and when to use them" (March 5, 2026) states its best advice as "start with the simplest pattern that works." Pattern complexity should match actual requirements. Parallel processing belongs in a workflow only when concurrent execution provides clear benefits, and evaluator-optimizer loops, in which one agent critiques another's output, should be implemented only when they improve output quality in a way that can be measured.